`setting_sources=[]` is the way to opt out of loading filesystem settings in the Claude Agent SDK for Python, version 0.1.60 or later. The default behind it changed twice. Version 0.1.0 stopped automatically loading settings files (`settings.json`, `CLAUDE.md`), slash commands and subagents. That isolation lasted only until 0.1.53, and from 0.1.53 filesystem settings loaded unless the developer opted out.

```python
from claude_agent_sdk import ClaudeAgentOptions

options = ClaudeAgentOptions(setting_sources=[])
```